**Zoom Video SDK with Next.js, Vue or Nuxt**

An app on Next.js or Vue/Nuxt splits its Zoom Video SDK work between server and browser. The JWT token is generated on the server side, while the SDK itself is used on the client side only, and server-side rendering (SSR) brings considerations of its own. The video-sdk/web skill of the Zoom plugin, in Anthropic's knowledge-work-plugins repository, sends developers on these frameworks to one document for all three subjects: Framework Integrations, at `examples/framework-integrations.md`.